The lowercase-named server4agent component is part of Server4Agent, a plugin in the Claude marketplace. Its description says that it builds and hosts web pages, sites, apps, APIs, bots and scheduled jobs at a live URL. The hosting is described as taking place on a persistent server, one that keeps these projects running after the conversation ends.